Enterprise Frontier Safeguards (EFS), announced by Anthropic on September 1, 2026, will store data in cloud infrastructure that the customer controls. Anthropic stated this as a property EFS will have when it is ready; at the time of the announcement, eligible enterprises could request access, and the rollout was scheduled to begin later that fall.